**New Claude admin here. Teams keep linking third-party apps. Can I limit them without configuring each one by hand?**

Set a default cap. On the Linked platforms page of your Claude Console, a member with the Admin or Billing role goes to **Default spend cap** and clicks **Set default**, or **Edit** to change an existing one. With Linked billing (beta), that amount applies in full to each linked app that has no cap of its own. A $100 default gives every such app its own $100 monthly cap; the apps don't share it.

An app that already has its own cap keeps using that one. To move it over, click the app, **Edit spend cap**, and then **Remove cap**. It then uses the default cap, or has no cap if there's no default.